**Launch memo: the Ruby tutoring chat on Amazon Bedrock**

To the team taking over the tutoring chat: here is how the service reaches Claude on Bedrock's `bedrock-runtime` endpoint and what remains to do before launch.

**Authentication.** The app holds a Bedrock bearer token, which stands in for AWS credentials. Anthropic's Ruby SDK receives it as `api_key`:

```ruby
require "anthropic"

client = Anthropic::BedrockClient.new(
  api_key: "your-bearer-token",
  aws_region: "us-west-2"
)

message = client.messages.create(
  model: "us.anthropic.claude-opus-4-6-v1",
  max_tokens: 1024,
  messages: [{role: "user", content: "Explain long division."}]
)
puts message.content.first.text
```

Do not upgrade the SDK casually. Its latest version defaults to API version `2026-10-21`, which models numbered 4.6 or lower don't support on Bedrock and can answer with a 400 error. Our model falls in that range, so the version stays pinned.

**Logging.** Turn on Bedrock's invocation logging service, which captures our prompts and Claude's completions. Anthropic advises logging on at least a 30-day rolling basis, so that we can understand how the chat is used and investigate possible misuse. Enabling the service does not open our content to AWS or to Anthropic.

**Long sessions.** Tutoring conversations grow. Compaction on demand can summarize one, with three conditions attached: it is a beta, it runs on supported models only, and it requires the InvokeModel API rather than Converse. The SDK already calls InvokeModel on this endpoint. The beta name is `compact-2026-09-04`, and InvokeModel reads it from the `anthropic_beta` array in the request body.

**Under evaluation.** Resumable Messages is also reachable through InvokeModel, and it too is in beta.